**`session.status_terminated` is not an error-only event**

It is easy to read `session.status_terminated` as a crash report, but Claude Managed Agents emits it on completion as well as on error. What the event does establish is that the session ended and is irreversibly unusable. It therefore settles one question, whether the session can still be used, and leaves open another, whether the work succeeded. Monitoring code that pages someone on every `session.status_terminated` would fire for sessions that completed normally.